Section 8.4 of the clinical-trial-protocol skill, in Anthropic's anthropics/healthcare repository, sets out who is told about an unanticipated problem and when. The institutional review board (IRB) receives a report within the timeframe that the IRB itself specifies, typically 5-10 days. The sponsor receives a report within 24 hours. For the FDA there is no fixed site deadline in this part of the protocol, since the sponsor determines whether FDA reporting is required.